A person who wanted `mv` commands to run without a prompt in Claude Desktop's Code sessions needed an allow rule that covered them, for example `Bash(mv *)`. Without a matching rule, Code stopped to ask before it ran `mv`. This question arrived with Claude Desktop v18.57950.2 on 2026-12-09, as a change to Accept edits mode.